**Q: I've used Anthropic beta APIs before, so I assume I have to put the tunnels beta flag into `betas` myself on the Terraform tunnel data source. Is that so?**

You don't have to. The `anthropic_beta_tunnel` data source in the Anthropic Terraform provider (`anthropics/anthropic`), which represents an MCP tunnel for reaching MCP servers inside a private network, always sends `mcp-tunnels-2026-06-22` in the `anthropic-beta` header. Its `betas` argument is optional and takes a List of String. Whatever you list there is sent in addition to `mcp-tunnels-2026-06-22` and in addition to the `betas` set on the provider itself. The header therefore combines three things: the value that is always sent, the provider's `betas`, and the data source's `betas`.